Gateway pods in a Helm install of a Claude Enterprise MCP tunnel receive the connect token through the `TUNNEL_TOKEN` environment variable, which references a Kubernetes Secret. This command prints the Secret that each of those pods reads:

```bash
kubectl -n mcp-tunnel get pods -l app.kubernetes.io/instance=mcp-tunnel,app.kubernetes.io/component=gateway \
  -o jsonpath='{..env[?(@.name=="TUNNEL_TOKEN")].valueFrom.secretKeyRef.name}'
```

Use it after switching to a new Secret, and continue only if the new name appears with no other name beside it. An install with another name uses that name in place of `mcp-tunnel`.